**Where an unfair shortlist begins: the hiring-screener skill**

The hiring-screener skill is one of the skills in Anthropic's small-business plugin, published in the anthropics/knowledge-work-plugins repository on GitHub. Its reference file `gotchas.md` catalogs failure modes: mistakes that produce an unfair shortlist, an indefensible one, or a candidate experience that costs the business owner their reputation. Most entries explain why the mistake matters and set a bad handling beside a good one.

The first failure is screening without a rubric, meaning a set of named criteria that every candidate is scored against. Without one, the skill argues, scoring runs on impressions, and impressions are where bias lives. There is also nothing to show an owner or a candidate who asks why. A line such as "I've read all 40. Here are the 5 strongest." cannot be checked by anyone, including the model that wrote it. When the job post supplies no rubric, Claude is instructed to say so before reading any resumes and to offer to build one, a step the skill's example puts at ten minutes.

Having a rubric is not enough if other factors slip into the ranking. The skill tells Claude not to score anything the rubric does not name, such as an employment gap or typos. Several such factors are unlawful, all are noise, and the owner cannot see them acting because the score looks the same either way.

A related trap is what the skill calls the "prestige proxy." School name, resume polish and job-title inflation track money and schooling far more than they track competence in the work. In the trades particularly, the skill notes, the best candidate frequently has the worst-looking document.